A reader of the overnight run's reply finds a file path and a handful of one-line decisions just above the closing line, but never the contents of that file pasted in. If the session cannot execute code, a single line explains that the file does not exist for this run. That file is the short Operations page, one output of `morning-plant-pulse` in the Claude for Manufacturing plugin.